The credential endpoints of the Claude Tag API (beta, Claude Enterprise organizations only) share one URL prefix:

```
https://api.anthropic.com/v1/organizations/claude_tag/bundles/{bundle_id}
```

The `{bundle_id}` segment is the ID of the Bundle whose credentials are being managed, and a path such as `/credentials` follows it. Each request to these endpoints sends an Enterprise Admin API key together with the Claude Tag API headers.